Tomás maintains an agent that resets throwaway test machines. To keep it unattended, he added code that approves each shell command before it runs. One day Claude requests `rm -rf ~`, and his automatic approval doesn't let it through.

This is how the Claude Agent SDK is designed. His code is a `PreToolUse` hook, which runs at the first step of permission evaluation, before a tool call executes. A `PreToolUse` hook that returns `allow` can't approve an `rm` or `rmdir` command whose target Claude Code recognizes as a critical path, and `rm -rf ~` is one such command.

The limit covers `rm` and `rmdir` on recognized critical paths specifically. Separately, any `allow` from a hook still leaves the deny-rule and ask-rule steps in force. Tomás shouldn't count on the hook's `allow` to clear deletions aimed at a critical path.